Rakuten runs task-based long-running agents that use memory in Claude Managed Agents to learn from every session and avoid repeating past mistakes. The learning happens within workspace-scoped, observable boundaries. Rakuten reported that its agents "distill lessons from every session, delivering 97% fewer first-pass errors at 27% lower cost and 34% lower latency."